Anthropic's proposal-builder skill, in the Small Business plugin, has a gotchas file telling Claude to record each proposal's outcome as won, lost or no response, with the final price and the reason when it's known. Its example:

```
Ridgeline — lost. USD 18,650. Dana said a competitor came in at USD 16,000.
Our per-unit was USD 3,550; theirs implies about USD 3,050.
```

The file explains that won proposals become tomorrow's comparables, lost ones are more valuable still, and nothing else in the plugin captures them.